While preparing files for next week's design session, a bioinformatician wonders whether she should collect related sequences for the target, for the designed binders, or for both. The guide for Binder Gauntlet, the miniprotein binder skill in Anthropic's `anthropics/life-sciences` marketplace, answers: for the target only.

It recommends, but does not require, a multiple-sequence alignment for the target in a3m format. A multiple-sequence alignment lines up the target with related protein sequences, and some structure predictors score the target side better when they have one. She should build it in advance, using the predictor's own tools.

Nothing of the kind is prepared for the other half of the complex. In Binder Gauntlet the binder side is always a designed sequence with no alignment.